The public add-in store is not available to Microsoft 365 Government tenants, so an agency can't get Claude into Excel, Word, and PowerPoint from there. Instead, the agency's Microsoft 365 administrator works in the Microsoft 365 admin center: upload the XML manifest that points Office to the add-in, then assign it to the users who should have it. That is how Claude for Microsoft 365, an early access add-in in Claude for Government, reaches agency users.